**When Claude Desktop switches off an extension you installed**

A member on a Team or Enterprise plan may find that the Claude desktop app has turned off one of their desktop extensions, the local MCP servers that run on the device. The way back goes through an Owner of the organization. The member asks the Owner to allow it or, for one that came from an `.mcpb` file, to upload it and put it on the allowlist, which makes it installable from the directory. The **Extensions** page marks this state with two labels: **Disabled** and **Not allowed in your current organization.**